When Remote Control is unavailable in Claude Code, two places are worth inspecting for a variable that switches off feature-flag evaluation: the shell environment and the `env` block of a `settings.json` file. A variable of the blocking kind has to be removed from wherever it was set before you can connect to your local session from a phone or browser. The two names that always block the feature are `CLAUDE_CODE_DISABLE_FEATURE_FLAGS` and `CLAUDE_CODE_DISABLE_NONESSENTIAL_TRAFFIC`, and one of them alone is enough.